**Why isn't my Markdown doc labeled as Markdown?**

*I filter Compliance API project attachments by `mime_type`, looking for Markdown and Word types. Among the text documents in our Claude Enterprise projects I get zero matches.*

Text documents have `type` `project_doc`, and a `project_doc` is always `text/plain`, whatever the file name suggests:

```json
{
  "id": "claude_proj_doc_01YnT8sBcWvUtXzQpMkRfDgH",
  "created_at": "2026-04-10T08:09:11Z",
  "filename": "requirements.md",
  "mime_type": "text/plain",
  "type": "project_doc"
}
```

That category also covers documents, such as Word files, that claude.ai converts to text when they are added to a project. Those are listed as `project_doc` rather than `project_file`, so a filter on a Word MIME type misses them. Read their text with Get project document content.